A support engineer at a remote coaching platform notices something odd in a usage report: a one-on-one call shows five attendees. The client had been on a train, and their connection kept dropping.

Two of the accurate-tracking practices in the Zoom plugin's minutes-calculation guide (anthropics/knowledge-work-plugins) address this case. The first is to handle reconnections, because participants may disconnect and rejoin. The second is to deduplicate participants, because the same user may rejoin multiple times.

Both matter because the Zoom Video SDK bills in participant-minutes, the sum of each participant's session duration, and the guide's example computes those durations from each record's `join_time` and `leave_time`. The engineer's tracking code should therefore expect people to drop out and come back, and should recognize a returning user as the same person rather than counting a new attendee each time.